Trimming a request down to its required fields seemed tidy to a developer on a language-exchange forum, who is setting up a new nightly agent digest. Her reviewer spots that one optional line has gone and asks her to restore it.

The line is `async_tools`. In Claude Managed Agents, a scheduled deployment (beta, header `managed-agents-2026-04-01`) creates a session each time its cron schedule fires, and the recommendation is to set `async_tools` on new deployments. The value `{type: "enabled"}` gives each run's session async tools. As an argument to `client.beta.deployments.create` in Python:

```python
async_tools={"type": "enabled"},
```

In a JSON body it is `"async_tools": {"type": "enabled"}`.

The setting has a consequence beyond the deployment itself: async tools change how a client answers calls. Any client code on the forum's side that answers calls has to be written with that in mind.